**The `admin_api_key_created` activity type**

`admin_api_key_created` is an activity type in the Claude Compliance API that records the creation of an admin API key. It is returned by `GET /v1/compliance/activities` as an element of the `data` array. Its `admin_api_key_id` field is a string holding the tagged ID of the key that was created. The record also has an `actor` describing who performed the action, along with an optional `id` for the activity itself.